**I came back from a long weekend to a huge pile of iMessages on my Mac. Someone told me Claude's iMessage extension can sum them up for me. Is that right?**

That's right. With the Read and Send iMessages extension from the Claude marketplace, you can ask Claude to summarize your recent messages and to help you understand what is most important in them. After a weekend away, you might ask, "Summarize my recent messages and tell me which ones matter most." The extension works with Apple's Messages app on macOS, and two of its tools are `read_imessages` and `get_unread_imessages`. It needs your explicit permission through macOS security prompts before it can access Messages.